**Asking in a sentence or with a command**

You can phrase a research request as an ordinary sentence, like "Research quantum computing developments" or "What are current trends in renewable energy?". You can also type a command name beginning with a slash and add its argument, as in `/market-trends artificial intelligence` for industry trends or `/competitive-analysis Tesla` for a company. Both forms work in the Claude Agent SDK's Python demo called the Multi-Agent Research System, which is `research-agent` in the `anthropics/claude-agent-sdk-demos` repository.